# How to follow member requests to admins through the Compliance API

Members of an organization can ask admins for things, and the Compliance API activity feed (`GET /v1/compliance/activities`) logs both the request and the answer.

**1. Filter for the two request types.** The `activity_types[]` query parameter selects activities by type, and it cannot be combined with `exclude_activity_types[]`.

```http
GET /v1/compliance/activities?activity_types[]=admin_request_created&activity_types[]=admin_request_resolved
```

**2. Read the openings.** An `admin_request_created` activity means that an organization member created an admin request: a seat upgrade, a role upgrade, a limit increase, a request to join the organization or an end-user invite. It carries a `request_type` string.

**3. Read the answers.** An `admin_request_resolved` activity means that a member's request for admin action, such as a request for the Developer role, was approved or dismissed. The feed records it even if the decision changed nothing else about the member. Three fields describe the outcome:

| Field | Meaning |
|---|---|
| `admin_request_id` | Tagged ID of the answered request, in the form `adrq_...` |
| `decision` | `"approved"`, `"dismissed"` or `"unspecified"` |
| `request_type` | Kind of request answered, for example `"role_upgrade"` |

**4. Add the optional detail.** On a resolved activity, `requested_role` names the role the member asked for when the request was for a role. `requester_user_id` identifies the member who filed the request, and it is unset for request types that no member account filed. Both fields can be missing or null.

**5. Page to the end.** A page can contain fewer than `limit` activities while `has_more` is `true`, so continue until `has_more` is `false`.